**Semantic-based chunking**

Semantic-based chunking is one of three main strategies for dividing documents into pieces for RAG (Retrieval Augmented Generation), alongside size-based and structure-based chunking. It uses NLP (natural language processing) techniques to group sentences or sections that are related to one another. The Claude Academy course "Claude with Amazon Bedrock" notes the trade-off: the method is costly, but the chunks it produces are more relevant.